**Allowing Developer Mode in Claude Desktop**

Whether Developer Mode is allowed became an administrator's choice through managed configuration in Claude Desktop v2.37337.1, released on 2026-10-13. The value is a boolean. Non-MDM and bootstrap deployments place it in the `workspace` object of their JSON, while device management (MDM) sets it by key name in a plist or the registry. The key is `developerModeEnabled`:

```json
{"workspace": {"developerModeEnabled": "<boolean>"}}
```